**Levels of Claude Tag settings, nearest to broadest**

A level, also called a Claude Tag scope, is a place where a Claude Tag setting can be stored. The Claude Tag API (beta, Claude Enterprise organizations only) orders them this way:

1. The Slack channel
2. The workspace that holds the channel
3. The organization's Slack defaults

Two kinds of channel can have one more level: a code channel, which is one started from another channel, and a channel shared across an Enterprise Grid.